**One block for a PDF manual and a plain-text transcript**

A product manual uploaded as `application/pdf` and a meeting transcript uploaded as `text/plain` are referenced the same way in a Claude Messages API request. Either Files API upload can be given a `title`, described with `context`, and have citations switched on with `citations`, though all three extras may be omitted. The block type that serves both files is `document`:

```json
{"type": "document", "source": {"type": "file", "file_id": "file_011CNha8iCJcU1wXNR6q4V8w"}, "title": "Document Title", "context": "Context about the document", "citations": {"enabled": true}}
```